An operations analyst writes prompts about her company's invoice approval process, and one ordinary word keeps appearing in them: "workflow". In Claude Code, that word served as the trigger keyword for a dynamic workflow, in which Claude orchestrates work across many agents in the background. She only wants an answer about invoices.

Claude Code 2.1.157 gave her two ways out. It added a "Workflow keyword trigger" setting in `/config` to stop the word "workflow" in a prompt from triggering a dynamic workflow. For a one-off case, pressing backspace right after a workflow trigger keyword began dismissing the workflow request, the same as alt+w, instead of deleting a character.

Version 2.1.160 later renamed the trigger keyword from `workflow` to `ultracode`, after which the word "workflow" no longer triggered a run.